`default_source_urls` is an optional array of strings on the `ccr_agent_created` activity, which GET `/v1/compliance/activities` in the Claude API returns when a Claude Code agent is created. It lists the repository URLs that the agent works on by default. Each URL is reduced to scheme, host and path, so credentials and query parameters are never included. The array holds at most 100 entries, and the boolean `default_source_urls_truncated` is true when more repositories than that were granted.